**Claude only asks for one tool call per response, right?**

I wrote my handler for the Claude API to grab a single tool request and run it. A colleague says that will break eventually.

Your colleague has a point. Claude can request multiple tool calls in a single response. Suppose you provide a calculator tool and a user asks, "What's 10 + 10 and what's 30 + 30?" Claude might send two separate tool use blocks, one requesting 10 + 10 and another requesting 30 + 30. A tool use block is the part of a response in which Claude asks your code to run a tool. A handler that reads only one block would miss the second request. Each block has its own unique ID, which you match when sending back results.